`claude_file_deleted` is not recorded in the Claude Compliance API's Activity Feed for files that are deleted along with a chat. When reconciling a missing file, look for the chat's `claude_chat_deleted` activity as well. That second check has a gap of its own: if the organization's retention policy deleted the chat, the feed holds no `claude_chat_deleted` activity for it either.